Long documents sent to the Claude API generally get a shorter time-to-first-token, the delay before output starts, when prompt caching is in use. A developer might expect the costlier 1-hour option to be quicker than the default, but it is not. In latency terms there is no difference between the two TTL (cache lifetime) options, the 5-minute cache and the 1-hour cache.